`session.outcome_evaluation_ended` and `session.updated` are two session webhooks in Claude Managed Agents (beta). `session.outcome_evaluation_ended` fires when outcome evaluation for a single iteration has completed. `session.updated` fires when session properties change, for example when the session's name or configuration is updated. As with other webhook events, each carries only the event `type` and `id`, so details come from a `GET` call.